Priya runs the backend for a tutoring marketplace. Each of her customers has a user profile on the Claude API, and she wants to hand one customer a link that takes them to Anthropic's Verification Portal. She has been wondering whether she must assemble such a link by hand.

The Claude API has an endpoint for this job, called Create Action URL. A `POST` to `/v1/user_profiles/{user_profile_id}/action_urls` creates a link that sends the profile's end customer to the Verification Portal. Priya puts the customer's profile ID in the path, names the action in the body, and passes the returned `url` to that customer.

```bash
curl https://api.anthropic.com/v1/user_profiles/$USER_PROFILE_ID/action_urls \
    -H 'Content-Type: application/json' \
    -H 'anthropic-version: 2026-10-21' \
    -H "Authorization: Bearer $ANTHROPIC_API_KEY" \
    -d '{"action": {"type": "enroll_end_user"}}'
```